# How to connect an unlisted HTTP API to Claude Tag

Claude Tag's **Add a connector** list doesn't cover every service. For one that is missing, an admin adds a custom connector, which works for any service with an HTTP API.

**1. Gather three things from the service.**

- A service-account credential, meaning an API key, token, or OAuth client. Don't use your personal login.
- The API host, for example `api.example.com`.
- How the API authenticates: which header or flow it expects. The service's API authentication docs answer this if you're unsure which credential type to pick.

**2. Open the form.** Go to **Organization settings > Claude Tag** (`claude.ai/admin-settings/claude-tag`). Under **Claude's access**, select the **Claude's connectors** tab, click **Add**, and choose **Custom connector** at the bottom of the list.

**3. Fill in the fields.**

- **Name**: a label for the connector, such as "Internal billing API".
- **Credential type**: the type that matches how the API authenticates.
- **Allowed websites**: the API's host. The credential is sent only to hosts listed here. A wildcard is accepted as the leftmost label, but `*` alone is not, because a credential is always limited to specific hosts.
- **Path prefixes** (optional): URL paths under the host to which the credential is restricted.
- **Custom headers**: extra headers that the API requires beyond the credential. This field appears only when the credential type is Bearer.

**4. Check the reach before saving.** If the host isn't on the **Claude's connectors** tab yet, the connector is on in every workspace and channel once you save it. If the host is already listed under **Custom hosts**, the new credential starts off everywhere until you choose where it applies.